**During my first `ant auth login`, the browser asked me to pick a workspace. Does it matter which one? I assumed my login covers everything in my account.**

It matters. A regular sign-in to Anthropic's `ant` CLI issues a token scoped to the workspace that you select, and the CLI can see only resources belonging to that workspace. You make the choice in the browser the first time you sign in under a profile, the name under which the CLI stores a sign-in. If you belong to several Claude Console organizations, you choose the organization before the workspace. When you already know the workspace's ID, pass it directly and the workspace picker is skipped:

```bash
ant auth login --workspace-id wrkspc_01...
```